The admin console for a moving company's crew-dispatch agent logs only what the agent says, plus any failure to start a session. One week the Asana login went bad, no start-up failure was recorded, and the console gave no hint why tasks weren't updating.

The console was watching the wrong place. In Claude Managed Agents, a vault credential that is invalid for a declared MCP (Model Context Protocol) server doesn't make session creation fail. The session is created successfully, and a `session.error` event describes the MCP auth failure. The console should read the session's events and display that one.

A failure is also not final for the session. Authentication is retried on the next transition from `session.status_idle` to `session.status_running`, so the console can keep watching after that transition to see whether another `session.error` arrives.